**Q: I'm the admin on our Claude Enterprise org. Can I stop Claude Code from running curl or sudo, and keep it out of our .env files, for everybody at once?**

Yes. Managed settings on Claude Enterprise, the rules that admins set centrally for Claude Code, cover both cases. To block specific bash commands, deny rules like these:

```
Bash(curl:*)
Bash(sudo:*)
```

To prevent access to sensitive files, deny rules like these:

```
Read(.env)
Read(./secrets/**)
```

The `curl` and `sudo` rules are examples, and other commands can be blocked too. An organization on Claude Console/API has no native UI for these rules and would have to push settings to developer machines via MDM or config management.